# Five assumptions about Claude API requests that newer models break

**"No `thinking` field means no thinking."** On Claude Opus 5, thinking is on by default. A request without the parameter runs adaptive thinking. Turning it off takes `thinking: {type: "disabled"}` with effort (`output_config.effort`) at `high` or below.

**"Lowering effort makes `disabled` acceptable."** Claude Opus 5.5 returns 400 `"thinking.type.disabled" is not supported for this model. ...` at every effort level, and the `budget_tokens` form draws the same message with `"thinking.type.enabled"`. Omit `thinking` and lower `output_config.effort`. Fable 5/5.1/5.2 and Mythos 5/5.1/5.2 also refuse `disabled` at any effort, and the fix is to leave the `thinking` param out entirely.

**"A 400 means the body is wrong."** Fable 5/5.1/5.2 and Mythos 5/5.1/5.2 require 30 days of data retention. Under zero data retention (ZDR) or any shorter setting, every request, however valid, gets "In order to access this model, your organization or workspace must have data retention enabled." ZDR works only if Anthropic expressly authorizes it. Check the retention configuration first.

**"A 200 means the output fits my schema."** When Claude Opus 5.6 or Claude Sonnet 5.6 never produces matching output, the response is a 200 with `stop_reason: "schema_enforcement_failed"`. Amazon Bedrock returns a 400 for that case. These two models also reject a structured-output or strict-tool schema containing a keyword outside JSON Schema, such as `nullable`, with a 400.

**"The newer Haiku is a drop-in swap."** Claude Haiku 5.5 returns 400 for an assistant prefill, for `budget_tokens` and for a `fallbacks` list, since it has no server-side fallback. Claude Haiku 4.5 accepts prefill and `budget_tokens` on every API version, and the sampling parameters only on `2023-06-01`.